To see the memory curation jobs, called dreams, in a Claude Managed Agents workspace, a developer requests a list ordered from most recent to oldest. Archived dreams stay hidden unless `include_archived` is `true`. A page holds up to 20 items by default, `limit` can raise that to at most 100, and the `page` cursor moves through further results. For this research-preview feature, the Python method is `client.beta.dreams.list`:

```python
for listed_dream in client.beta.dreams.list(limit=20):
    print(listed_dream.id, listed_dream.status)
```